The prefix check test finds places where code edits earlier parts of a conversation, such as `system`, `tools` or past messages, and then sends thinking blocks back. On Claude Fable 5.2 those edits cause 400 errors. Run the test against `claude-fable-5-2` before switching production traffic if your code assembles the `messages` array itself. The step belongs in migrations from Claude Fable 5 and in migrations from Claude Opus 5.5.